A contractor named Tomás inherited a half-written cleanup function from a logistics startup. It is meant to remove an unwanted vault from the company's Claude API setup, but the previous developer left a comment asking where the identifier belongs and what it looks like.

The answer comes from the beta Delete a Vault endpoint, `DELETE /v1/vaults/{vault_id}`. It has exactly one path parameter, `vault_id`, a string that uniquely identifies the vault being removed. The identifier therefore goes into the URL itself. Vault IDs begin with the prefix `vlt_`, as in `vlt_011CZkZDLs7fYzm1hXNPeRjv`.

With that sample ID, the request line reads:

```
DELETE /v1/vaults/vlt_011CZkZDLs7fYzm1hXNPeRjv
```

Tomás rewrites the function to take a single string argument and append it after `/v1/vaults/`. When he searches the company's records for the right value, he looks for strings starting with `vlt_`.